An engineer who runs automated code-review agents has a dashboard that shows a run as finished whenever it goes quiet. She cannot tell a declined task from a completed one, and problems with a repository look like any other failure.

For Managed Agents, version 0.130.0 (2026-09-30) of the Anthropic TypeScript SDK addressed both gaps. It added a refusal stop reason and `stop_details` to session idle events, so her handler can look at an idle event and see that the session stopped on a refusal. It also added repository error types to Managed Agents session errors, which lets the dashboard report those errors separately.

The previous release helps with fetching events: version 0.129.0 (2026-09-28) added typed event type values to the Managed Agents events list filter. Upgrading to 0.130.0 or later gives her all three additions.